Testing many subgroups with no multiplicity adjustment risks false positives, so such results need an exploratory label, an acknowledgment of their limitations and a place in the exploratory analyses part of the report. For a visual assessment of consistency, each subgroup's mean difference, odds ratio or hazard ratio with 95% CI is drawn next to the overall effect. That graphic is the forest plot, which Section 9.4.7 of the Step 4 reference in Anthropic's clinical-trial-protocol skill (anthropics/healthcare) uses for subgroup analyses.